**Q: Our Zoom Contact Center app has been stable for a long time. As long as nobody touches the code, it should keep running on the SDK version we shipped with, right?**

No, unchanged code is no guarantee. The versioning and compatibility reference of the Contact Center skill in the partner-built Zoom plugin, kept in Anthropic's knowledge-work-plugins GitHub repository, says that Zoom enforces SDK minimum versions quarterly. An older SDK can therefore stop functioning in production even though the application code has not changed. The same reference says that Zoom announces its enforcement windows with advance notice, so a team can learn about an upcoming window before it takes effect and compare the new minimum with the SDK version it has in production.